# How Claude for Government works after the web app's retirement

Claude for Government Web was the web app through which agency staff used Claude in a browser. It is retired, and users can't open it anymore. One route back to their earlier work remains: the Claude for Government Web import, which a user runs to copy their data into Claude Desktop.

Daily work now happens in the Claude Desktop app, connected to Claude for Government and deployed by the agency's IT team. Chat, Cowork, and Code are all used there. The browser has three remaining jobs: signing in, viewing one's account, and administering the service.

The move also changes where data is kept. Claude Desktop stores conversations, projects, and files on each user's device. As a result, projects aren't shared between people, and two colleagues can't work from one common project as a team could with a shared project in the web app.

Skills can still be distributed centrally. When an administrator adds skills as a plugin in the admin portal, the same skills go to a whole group of users. The administrator has two scopes to choose from:

- **The tenant**, so that everyone in it has the skills.
- **One organization**, so that everyone in that organization has them.

An agency planning the move therefore treats the two kinds of material differently. Projects and files belong to one person's device, while skills that many people need are added by an administrator as a plugin.